Predictable layouts, cookie-cutter design, cliched color schemes and overused fonts make a generated interface look like what users call "AI slop". Two sentences of prompt text address all of them:

```text
<frontend_aesthetics>
NEVER use generic AI-generated aesthetics like overused font families (Inter, Roboto, Arial, system fonts), cliched color schemes (particularly purple gradients on white or dark backgrounds), predictable layouts and component patterns, and cookie-cutter design that lacks context-specific character. Use unique fonts, cohesive colors and themes, and animations for effects and micro-interactions.
</frontend_aesthetics>
```

This is the `<frontend_aesthetics>` snippet for Claude Opus 4.8. Pair it with a concrete design spec or a request for proposed options before building, since it works well with both of those variety techniques.